**I filtered user activity to one project and all the session counts under the unified metrics came back 0. Bug?**

No, that is expected. On the Claude API's beta List User Activity endpoint (`GET /v1/organizations/analytics/users`, Claude Enterprise, `read:analytics` key), a `project_id` filter limits each member's row to their claude.ai chat activity in that project. Sessions aren't measured per project, so every count in `chat_cowork_unified_metrics.sessions` is 0 on those rows.

```
GET /v1/organizations/analytics/users?date=2026-04-01&filter[]=project_id:{id}
```

Here `{id}` is a tagged project id beginning with `claude_proj_`. The project filter has a second limit to plan around: it cannot be combined with `group_by[]` or with an `rbac_group_id` filter in the same request.